Picture an organization on Claude Platform on AWS with four workspaces: the Default Workspace, one that already has a key, an older one with data and no key, and a brand-new one. For a customer-managed encryption key (CMEK), the first two are ruled out. The older workspace qualifies, but what it already holds remains under Anthropic's key. That leaves the new workspace as the ideal place to attach the key.